A fundraising tool drafts thank-you letters to donors. The letters should read like personal correspondence, but they come back with headings, bold phrases and bullets. The developer's own prompt looks the same way: nested bullet points under pound-sign headings, with key rules in bold.

That resemblance is worth acting on. With current Claude models, including Claude 4.6 and later, a prompt's formatting might influence the formatting of the response. The guidance is to match the prompt's style to the output you want. For example, removing Markdown (the asterisk and pound-sign styling notation) from the prompt can reduce the Markdown in the output.

For the letter tool, the developer rewrites the instructions as ordinary paragraphs, keeping the same content but dropping the bullets, headings and bold. The effect is a possible influence rather than a guarantee, and explicit formatting instructions remain available when more control is needed.